# Decision guide: bringing a stronger model into a Claude Code task

Claude Code has four ways to combine model strengths. The deciding question is when the stronger model should run and who starts it.

**From now on, for everything: `/model`.** You switch models, and the new one runs from the next request onward. The advisor tool is deprecated and turns off in January 2027, and Claude Code has been optimized to run without it, so a single strong model chosen with `/model` is the recommended replacement.

**For planning only: `opusplan`.** You enter plan mode, the stronger model runs there within `opusplan` limits, and Claude Code switches to Sonnet for execution.

**For one whole subtask: a subagent with `model` set.** The chosen model handles the entire delegated subtask. Either Claude delegates or you invoke the subagent.

**At decision points mid-task: the advisor tool.** A main model such as Sonnet 5.5 calls a second, typically stronger model when it needs guidance. Those calls tend to happen before Claude commits to an approach, when an error keeps recurring, and before it declares the work done. The timing is model-driven, so no rule guarantees a call at any of these moments.

Two properties of the advisor are fixed: it always receives the full conversation, and Claude controls when it is called. Anyone who wants more control or a different configuration should consider subagents or `opusplan`.

On cost, the advisor runs at decision points, not on every turn. A faster main model paired with a stronger advisor therefore typically costs less than keeping the stronger model on throughout. The session totals in `/usage` include advisor usage, which lets you see what a session with consultations consumed.